Priya spends a long stretch in Claude Code's plan mode working out how to split a billing module. By the time Claude presents the plan, the discussion has used a large share of the conversation context, and she would rather begin the implementation from the plan alone.

The `showClearContextOnPlanAccept` setting covers this. When Claude finishes a plan in plan mode, Claude Code shows an approval menu. With the key set to `true`, that menu gains a first option, **Yes, clear context and …**, which approves the plan, clears the conversation context, and starts implementing from the plan alone. It exists because planning can use a lot of context.

The key is a Boolean that defaults to `false`, and it can go in user, project, local, or managed settings:

```json
{
  "showClearContextOnPlanAccept": true
}
```